The signature on a thinking block is part of what an application sends back to the Claude API when it posts tool results with thinking enabled. The API relies on cryptographic signatures to verify the authenticity of thinking blocks. When tool results are posted, the thinking block that accompanied the tool request goes into the request whole and unmodified, with its signature included, so it should not be shortened, reworded or returned with the signature removed.